Planning next year's budget, the owner of a solar installation quoting tool wants to know which AI costs will stay with her company once installers start paying Anthropic directly for what they use.

Linked billing, a beta feature of Claude Platform OAuth, lets her app bill Messages API requests to an installer's own Claude organization. Two kinds of request remain her expense:

- **Requests inside a message batch.** Message Batches can't bill a customer.
- **Requests that use billable code execution features.** The Claude API refuses these with a 400 if they bill a customer.

Her back end sends both as requests that her organization pays for, such as with `bill_to` set to `self`. Claude Managed Agents can't bill a customer either. If Anthropic limits an organization to billing customers, paying for requests itself isn't an option, and features that can't bill a customer are unavailable.